A Cloud Run service that stays up all day will outlive any single Google identity token, since each lasts only about 1 hour. To keep Claude API calls authenticated through Workload Identity Federation, let the Anthropic SDK renew credentials: it automatically asks for another identity token and redoes the exchange before expiry. What it asks is your code, which should return a new token from the metadata server. That piece of code is the token provider.